A concert-ticketing assistant's history contains appended `role: "system"` messages, and some turns go to Claude Sonnet 5, which doesn't accept them. The developer's first patch deleted those messages from the database.

On the Claude API, filter them per request instead. Leave them out of that model's requests only, and put the instructions and tools still in force in its top-level `system` and `tools`. In Python:

```python
# For Claude Sonnet 5 requests only; history is left intact
messages = [m for m in history if m["role"] != "system"]
```

Keep the messages in the stored history, and send the full history again on a model that accepts them. Everything else, `thinking` blocks included, stays the same.

The pair diff from `prefix_diff.py`, the preserved-thinking migration script, can flag these switch pairs. When the system messages are the only difference, it is not a real finding.